Funnels in Savri, a web analytics platform listed in the Claude marketplace, can be read and changed by Claude from chat. Getting funnel stats is the job of `savri_get_funnel_stats`, while listing uses `savri_list_funnels`, creation uses `savri_create_funnel` and deletion uses `savri_delete_funnel`. Those four names make up the funnel tools of the Savri Claude Connector.